Was the requested artifact produced and usable? Were the appropriate tools and required context used? How does the result stand against a curated reference? How much time and model usage did the task take? These four questions correspond to Outcome, Execution path, Quality, and Resource use. Cresta asks them, in addition to checking task completion, when it scores the build tasks given to Conductor, its agent for building other agents.